**Any discounts on Claude Platform, or is it flat per token?**

It isn't only a flat rate. Claude Platform pricing includes batch discounts and prompt caching rates on top of the base token prices. The base figures, such as $2 per million input tokens and $10 per million output tokens for Claude Sonnet 5.6, are therefore only part of the picture. The complete pricing is on the Pricing page of the Claude Platform docs, at https://platform.claude.com/docs/en/about-claude/pricing. Look up caching for the exact model you call, because the price of a cache read differs by model and no single figure applies to all of them.